# Recipe: switch a Compliance API feed reader to a new key

**Situation.** A job reads the Claude Compliance API Activity Feed incrementally, and its key is being rotated. You want to keep your place in the feed and then see which key is making calls.

**Step 1: keep the stored cursor.** A cursor is the opaque string that marks how far the job has read. Activity Feed cursors survive key rotation, so there is nothing to reset.

**Step 2: send the usual request with the new key.** The key needs the `read:compliance_activities` scope. Set `before_id` to the `first_id` that the job saved earlier:

```bash
curl --fail-with-body -sS -G \
  "https://api.anthropic.com/v1/compliance/activities" \
  -H "x-api-key: $ANTHROPIC_COMPLIANCE_ACCESS_KEY" \
  -H "anthropic-version: 2026-10-21" \
  --data-urlencode "limit=5000" \
  --data-urlencode "before_id=activity_01DeFgHjKmNpQrStUvWxYzAb"
```

**Step 3: keep the cursor pair straight.** Passing `first_id` unchanged as `before_id` yields activities newer than the saved position. Page until `has_more` is `false`, and save the `first_id` of that final response. A backfill job, which walks the other way, stores `last_id` and sends it as `after_id`.

**Step 4: look at who has been calling.** Most calls to the Compliance API emit a `compliance_api_accessed` activity. Scope a feed query with `activity_types[]=compliance_api_accessed`. Then, in your own client, pick the activities whose `actor.type` is `api_actor` and read `actor.api_key_id`. That value names the Compliance Access Key or Admin API key behind the call.

**Caveat for step 4.** Some calls, successful ones included, leave no activity in the feed. If the previous key no longer shows up among these records, that absence does not establish that nobody queried compliance data with it.